**Q: Can I skip the interview in the claude-for-legal IP Counsel Plugin and let it fall back on standard defaults?**

No, the plugin has no generic fallback. Every skill in the IP Counsel Plugin (`ip-legal`), part of Anthropic's claude-for-legal repository, reads your practice profile first. That profile is the `CLAUDE.md` document recording things like your enforcement posture, portfolio and approval matrix. If a skill finds placeholders in it, the skill stops and tells you to run the first-run interview:

```
/ip-legal:cold-start-interview
```

The plugin's README gives the reason in one line: "a generic IP posture is worse than no posture." The interview is conversational and takes ten to fifteen minutes.